**Decision guide: where a piece of information belongs in Canopy**

Canopy is the JIRA-like project management app defined by `prompts/canopy/BUILD_PLAN.md` in anthropics/riv2025-long-horizon-coding-agent-demo, an archived Anthropic repository. Its data model has projects plus issues, sprints, boards, users, labels, components, comments, an activity log, saved filters and custom fields. The questions below match common needs to those entities and fields.

*Is a Story, Task or Bug part of a larger body of work?* Set the issue's optional `epicId` to the parent epic.

*Is the item a Sub-task?* Use `parentId`, which points to its parent issue. The two hierarchy fields serve different issue types.

*Should the work be scheduled?* Give it a `sprintId`, which is optional. For its position within a column or the backlog, rely on `sortOrder`, the field for manual ordering.

*Are you tracking effort in time?* Enter `timeEstimate` and `timeSpent`, both in minutes, so ninety minutes of logged work is 90.

*Do you need a tag or an area of the product?* Labels suit names like "frontend" or "tech-debt", while components suit "API", "UI" or "Database".

*Does no built-in field fit?* Define a custom field for the project. Choose text, number, date, select, multiselect or user as its type, and supply an `options` list when the type is select or multiselect.

*Is the question about a person's standing in the app?* That is the user's `role`, which takes one of three values: admin, member or viewer.